**Exercising the paths that rewrite history**

Truncation, client-side compaction, a tool list that grows when a plugin connects and a lossy round trip through an app's own message types all change content already sent to the Claude API. On preserved-thinking models such as Claude Fable 5.1, those edits invalidate later `thinking` blocks. When recording request bodies for diagnosis, resume one conversation from storage or after a restart, attach a plugin or tool partway through another, and run a third until compaction or truncation fires. Each case applies only if the product has it. These conversations belong in the preserved-thinking capture set.